Why does nothing happen after the program asks to enter the meeting? A freelance developer building a note-taking bot for a podcast studio calls `Join()` in the Zoom Meeting SDK for Linux, then waits for `onMeetingStatusChanged()`, the callback that reports meeting status changes. It is never called. According to the Linux transcription bot guide in the partner-built Zoom plugin, the SDK's callbacks need a GLib main loop in order to work, and his program has none. The guide's solution is to include `<glib.h>`, create the loop and run it:

```cpp
#include <glib.h>

GMainLoop* loop = g_main_loop_new(NULL, FALSE);
g_main_loop_run(loop);  // Blocks until quit
```

Since `g_main_loop_run(loop)` blocks until quit, he places it after his setup code. The guide lists adding the GLib main loop among its key takeaways for the bot.